**Worked example: naming a tool in a web_fetch filter (Claude Managed Agents beta API)**

A developer configuring a Managed Agents agent wants to control which tools' results contribute URLs that the `web_fetch` tool may fetch. The tool filter for this accepts the string "all" or "none", or an object whose type is "all", "none", "only" or "except".

For the first two cases a bare string is enough. `BetaManagedAgentsWebFetchURLSourceShorthand` is the string form of a `url_sources` value that has no field other than its type, so "all" stands for `{"type": "all"}` and "none" stands for `{"type": "none"}`. The shorthand has only those two values.

An "only" or "except" list names individual tools, and each entry is a `BetaManagedAgentsWebFetchURLSourceToolReference` object. To name the `web_search` tool, the developer writes this entry:

```json
{
  "type": "tool_reference",
  "name": "web_search"
}
```

The object has two fields. The `type` field must be "tool_reference", and the `name` field holds the tool's name as a string.

Two rules apply to `name`. Its length must be between 1 and 128 characters, so an empty string is too short and a 129-character name is too long. It is also compared exactly, which makes upper and lower case letters different. Had the developer typed "Web_Search", the entry would not match a tool named `web_search`.